Sign-up steps for a new account, if your product has any, appear in the same browser session as the rest of connector sign-up with Claude (beta). Keep them short: Claude's request, the authorization request that asks for access to the person's account with you, lasts 30 minutes. Your authorization server saved that request in the browser session, so a server that resets the session at login has to carry the request over into the new session.